When several clients share one session, a reply carrying task output has to be matched to the right task. Version 0.3.347 of the Claude Agent SDK for TypeScript addressed this by putting an identifier in the control response for `get_task_output`. A client does the matching by reading that response's `task_id` field.